# Worked example: three individual subscribers move to a Claude Team plan

Ana, Ben, and Chloe each upgrade from an individual Claude plan to a Team plan. Each bought the individual plan in a different place, so each gets money back differently.

**Ana has a Max plan bought directly from Anthropic.** She upgrades in place. Her individual subscription is cancelled automatically, and she receives a prorated refund for the unused part of her billing period without asking for it. Anthropic issues the refund about 24 hours after the Team payment goes through, and her bank may take several more business days to show it. Unused credits she bought directly from Anthropic are refunded too. Ana had also claimed monthly API credits on Max. That Max/Ultra link ends with the upgrade, and a Team Owner or Primary Owner can claim the team's credits after the Team plan has been active for seven days.

**Ben has a Pro plan bought through Google Play.** When he upgrades, Anthropic asks Google Play to cancel his subscription and refund his unused time. Such refunds usually take one to two weeks. Ben checks Google Play afterwards, and if the Pro plan is still active he cancels it there.

**Chloe signed up for Ultra through the Apple App Store.** She can't upgrade to Team in place. She first cancels the iOS subscription in her Apple ID settings and then starts the Team upgrade. If she wants a refund for the App Store subscription, she must request it from Apple directly.